The `Result` field of `anthropic.BetaManagedAgentsUserToolConfirmationEventParams` records your decision on a paused tool call in a Claude Managed Agents session. In the Go SDK (beta) it is set to one of two constants: `anthropic.BetaManagedAgentsUserToolConfirmationEventParamsResultAllow` permits the call, and `anthropic.BetaManagedAgentsUserToolConfirmationEventParamsResultDeny` refuses it. Below, `current` is the streamed event that paused.

```go
confirmation := &anthropic.BetaManagedAgentsUserToolConfirmationEventParams{
    ToolUseID: current.ID,
    Result:    anthropic.BetaManagedAgentsUserToolConfirmationEventParamsResultAllow,
}
```